**Build-phase hooks: what they can do**

Build-phase hooks in Claude Code are deterministic checks that run on matching actions during implementation. They can:

- Block edits to protected paths such as generated classes or a frozen package
- Run the formatter and linter after file edits so drift never accumulates
- Keep credentials out of the diff
- Back any skill whose policy has to hold without exception

A skill is only advisory, and the hook is the deterministic layer behind it.